**Who answers which question about EFS on Google Cloud's Agent Platform**

Information about Enterprise Frontier Safeguards (EFS) on Google Cloud's Agent Platform is spread across Google and Anthropic. EFS is a beta feature in which Cloud Storage buckets in your own Google Cloud project hold encrypted copies of the prompts and responses that it covers.

*"Which models are supported, and how do we enroll?"*
Google's EFS documentation lists the supported models and the enrollment steps.

*"Who grants access?"*
Your Anthropic account team provides both access and the setup guide. An organization with no account team contacts the Anthropic sales team. Open the conversation by telling them if data retention or data sharing is on for any Claude model in your projects.

*"We read Anthropic's other EFS pages about Transcripts. Do they apply to us?"*
Those pages describe the Claude Console. For Agent Platform, put questions about storage, keys, Transcripts and Safety Cases to your account team.

*"We run a platform and want our customers to have EFS. Is the process the same?"*
No. Offering EFS to your own customers has a separate path, the Google Cloud setup steps for platforms, and you follow those instead.

*"Will Access Transparency cover these requests?"*
It won't. Access Transparency doesn't cover your requests to Claude Models on Google Cloud (Google managed).